The hiring team at a manufacturing firm has asked its IT administrator about a recruiting add-on for Claude. Before he answers, he wants to write down one detail for his inventory of tools: which outside address the add-on talks to.

For the Lusha Talent Sourcing plugin, the answer appears under "What's included" on its Claude marketplace page. The plugin includes a connector, meaning the component that links Claude to an outside service. That connector carries the same name as the plugin, Lusha Talent Sourcing, and it connects to `mcp-hr.lusha.com`.

Because plugin and connector share a name, he records them on separate lines. The plugin is the whole package, which also holds three skills: keep-a-list-live, leadership-change-sourcing and source-movable-talent. The connector is the single entry whose listed address is `mcp-hr.lusha.com`.